`tunnel.domain` and `tunnel.id` are the Helm values that hold an MCP tunnel's domain and ID in a Claude Enterprise install. On Docker Compose, the equivalents are `TUNNEL_DOMAIN` and `TUNNEL_ID` in the first host's `.env` file. To correct a wrong domain or ID, edit each wrong value to match what an Owner reads on the correct tunnel's page. Leave the edit undeployed at this stage, since deployment is a later step.